**When user and server values apply next to a Claude Desktop MDM profile**

User and server values that a device management (MDM) profile left unnamed began to apply at the first launch of Claude Desktop v18.19841.1 (2026-12-01), where the profile held only app-behavior keys. The override shrank to the keys written in the profile plus any keys able to undo them. Naming a key is enough to override it, even if its value is empty or cannot be read. An administrator who needs one more such key enforced has to add it to the profile. Examples of the app-behavior keys covered by this rule are `disableWslSessions`, `egressProxyUrl` and `disableAutoUpdates`.